**Q: Attentive plugin for Claude: what can it do with campaigns?**

The Attentive MCP server, which connects an Attentive account to Claude and other AI assistants, covers three kinds of campaign work according to its Claude marketplace listing. You can create campaigns and message groups. You can write content for SMS, RCS, push and email. You can also control sends by scheduling, pausing or resuming them. Two conditions from the listing apply. The channels and features you actually get depend on your Attentive account and its enabled capabilities, and the server instructs the AI assistant to request your confirmation before it creates or changes content, schedules sends, or changes live programs.